**Who fixes what: splitting Idira SWA federation work between teams**

In many organizations, one team runs Idira Secure Workload Access (SWA), another manages the Claude Console, and a third owns the application. Workload Identity Federation spans all three, because a JWT-SVID (the short-lived SPIFFE token that SWA issues) must agree with the federation issuer registered with Anthropic. This guide routes common situations to an owner. Failure reasons come from the Console's **Authentication events** tab.

| Situation | Owner | Action |
| --- | --- | --- |
| A new trust domain is added | Console | Register another federation issuer. Trust domains don't share issuer URLs or signing keys. |
| `jwt_issuer_mismatch` | SWA, then Console | SWA confirms that the token's `iss` is the trust domain's issuer URL. Console sets `issuer_url` to exactly that value, trailing slash included. |
| `jwt_kid_not_in_jwks` | Console | Verify that the rule's issuer points at SWA, not at the Kubernetes cluster. If it already does, examine key rotation and caching. |
| `aud` lacks `https://api.anthropic.com` | Application | Request the JWT-SVID with the Anthropic audience. |
| `jwt_lifetime_too_long` | SWA or Console | See below. |

The lifetime failure can be resolved from either side. A JWT-SVID's lifetime is `exp` minus `iat`, and it should be at most `3600` seconds unless the issuer's maximum was raised. The SWA team can lower the trust domain's `jwt.token_ttl`, or the Console team can raise the issuer's maximum lifetime.

After any issuer change, the token's `iss` claim should equal the issuer URL that is registered with Anthropic.